**Trimming the schemas of a quiz generator**

Teachers use a quiz generator that asks Claude Sonnet 5.6, on the Claude API, for questions in JSON. The code builds a fresh JSON output schema (the required shape of the reply) for every mix of subject and question count. Busy mornings now end in 429 responses with the error code `schema_compilation_rate_limit_exceeded`.

That code means the organization has used up its share of time to compile schemas, a limit on Claude Opus 5.6 and Claude Sonnet 5.6. Two remedies apply: retry later, or send fewer different schemas. For the generator, one shared schema with a list of questions could replace the many variants.

Consolidation is not enough everywhere. On Amazon Bedrock and Vertex AI, where the status is 529, and with HIPAA readiness or a customer-managed encryption key, the error is more likely even with one schema. There, send more slowly.